**Q: My Java code pairs the first Claude batch result with my first input row, the second with the second, and so on. Some summaries ended up attached to the wrong documents. What happened?**

The Message Batches API returns results in any order, so position tells you nothing about which request a result answers. Match on the custom ID instead. You assign it with `.customId("request-1")` when building each request, and you read it back with `customId()` on each result in the Java SDK:

```java
try (StreamResponse<MessageBatchIndividualResponse> results =
        client.messages().batches().resultsStreaming(batch.id())) {
    results.stream().forEach(response -> {
        String id = response.customId();
        System.out.println(id);
    });
}
```

Give every request its own ID, keep a map from ID to document, and look up the document using `id`.